# Where Claude Code's server errors come from

Claude Code gets its model responses from an inference provider, and most server errors originate there. On the Anthropic API the provider is Anthropic's own service. On Amazon Bedrock, Google Cloud's Agent Platform, Microsoft Foundry or a custom gateway, it is the service behind that endpoint.

Two messages illustrate provider-side failure. The first reports a 5xx server error, a problem on the server that usually passes:

```text
API Error: 500 Internal server error. This is a server-side issue, usually temporary — try again in a moment. If it persists, check https://status.claude.com.
```

The second reports overload:

```text
API Error: Repeated 529 Overloaded errors. The API is at capacity — this is usually temporary. Try again in a moment. If it persists, check https://status.claude.com.
```

A 529 reflects demand from all users together. It is unrelated to the reader's own usage limit, nothing is deducted from their quota, and Claude Code has retried several times by the time the text appears.

Both examples come from the Anthropic API, which is why they end with status.claude.com. That closing sentence follows the configuration. Bedrock, Agent Platform and Foundry setups are directed to that provider's service status, and a custom `ANTHROPIC_BASE_URL` puts the gateway host there.

Some errors in this group can also begin on the user's side. "Auto mode cannot determine the safety of an action" and "Agent terminated early due to an API error" cover such causes, for example an Amazon Bedrock account that can't invoke the classifier model, or a subagent that reached a usage limit.